**How to find information and handle work requests with the Epiq Access plugin for Claude**

The Epiq Access plugin lets Claude work with data from the Epiq Access platform. Its marketplace listing says that you can locate data quickly by asking natural language questions instead of navigating the platform, and that the connection to project and support request metrics improves decision-making. The steps below use the example prompts that the listing supplies.

1. **Look up a project.** To identify active projects and their key details, ask something like "What's the project number for the Henderson matter?"
2. **See what is available to you.** The plugin identifies workspaces and applications. The sample question is "What apps do I have access to?"
3. **Open your reporting.** For discovering reports and opening dashboards, say "Show me my dashboards."
4. **Follow your own submissions.** "Show me my open work requests" tracks the requests that you have submitted.
5. **Widen the view to your team.** "Show my team's work requests" monitors requests across projects.
6. **Act on a request.** Requests can be viewed, approved and rejected. The listing's example identifies one by number: "Approve request 12345."

Steps 1 to 3 cover finding projects, applications, workspaces and dashboards. Steps 4 to 6 cover work requests, and step 6 is the one that goes beyond looking things up, since approving or rejecting is a decision on the request.